An engineering manager named Fatima likes the risk rating that a model gives her team's pull requests, but the monthly cost is higher than she planned. Her first idea is to turn it off entirely.

The rating is a custom classifier in Claude Approvals, which is in public beta on Team and Enterprise plans. A custom classifier is a question defined in `def.yml`, and each run is billed to usage credits. Fatima has four ways to limit the cost:

1. **Cap one run** with `budget: { cost: 5 }` in `def.yml`. The cap uses estimated spend, so the bill can be higher.
2. **Cap the month** with a spend limit for classifier runs at **Organization settings > Usage**, which takes an Owner role.
3. **Pick a lower-cost model** by changing `model`, for example from `opus` to `sonnet`.
4. **Start fewer runs** by making edits to `def.yml` and `prompt.md` in one pull request.